For a key held in Azure Key Vault, the Anthropic Terraform provider accepts the Azure AD tenant ID, the key's name within the vault, and the vault's data-plane URI, in the form `https://{vault-name}.vault.azure.net` or `https://{hsm-name}.managedhsm.azure.net`. Anthropic's multitenant app is used when no application (client) ID is given; supply one only for a single-tenant app registration in the customer's directory. These map to `tenant_id`, `key_name`, `vault_uri` and `client_id` in `provider_config.azure` of `anthropic_external_key`. The example shows the single-tenant case.

```terraform
resource "anthropic_external_key" "example_external_key" {
  provider_config = {
    azure = {
      client_id = "<client_id>"
      tenant_id = "<tenant_id>"
      key_name  = "<key_name>"
      vault_uri = "https://{hsm-name}.managedhsm.azure.net"
    }
  }
}
```